**Shipping a model upgrade without changing the architecture**

A team that builds its own agent loop on the Claude API is responsible for scaffolding that may need tuning as models evolve. Anthropic describes a shorter upgrade path: "when a new model comes out, you update your agent to use it, rerun your evals, and ship the improvement without touching the architecture underneath." Evals here are the team's evaluations of its agent. The product that Anthropic credits with this workflow is Claude Managed Agents, which combines an agent harness tuned for performance with production infrastructure.